**What if my last block is already marked and I also set the top-level field?**

*Some code puts `cache_control` on the final message block, and a shared wrapper adds it at the top of the Claude request too. Does that conflict?*

The outcome depends on whether the TTLs (cache lifetimes) agree. A top-level `cache_control` enables automatic caching, which targets the last cacheable block. When the last block already has an explicit `cache_control` with the same TTL, automatic caching is a no-op and does nothing further.

Mismatched TTLs cause the Claude API to return a 400 error. An example is a top-level `{ "type": "ephemeral", "ttl": "1h" }` paired with a last block that uses the default 5-minute `{ "type": "ephemeral" }`. Align the two lifetimes or remove one of the fields.